A volunteer coordinator at a community garden, Devon, has twenty snapshots from planting day, a PDF handout with its pages out of order, and a video clip in the wrong size. He knows the result he wants but has no idea which editing menus would get him there.

Adobe for Claude, Adobe's plugin in the Claude marketplace, starts from a description. The user says what they want to make or change, and, according to the plugin's listing, Adobe can help turn ideas, images, videos, and documents into polished outputs. The listing gives four examples: editing multiple photos, creating assets, editing and organizing PDFs, and resizing video. Three of them match Devon's pile directly. He would describe each change in the conversation, for instance asking to edit the set of photos, to organize the handout, and to resize the clip.